Knowing the external ID alone does not let a caller assume the roles that handle retained data in a customer-held Amazon S3 bucket for Enterprise Frontier Safeguards (EFS). The caller also has to be an `anthropic-storage-broker-*` role within Anthropic's AWS account and AWS organization, and its `sts:SourceIdentity` must be one that the target role accepts: the media-erasure role, for example, takes only `anthropic-efs-purge`. The Terraform setup file applies this trust to five roles, ingest, read, maintenance, media-erasure and verify, and names them with a bucket-specific 20-character digest:

```hcl
name = "anthropic-efs-${local.role_digest}-${each.key}"
```